`firm-reminder.md`, an example in the invoice-chase skill of Anthropic's Small Business plugin, describes its tone toward a repeat late payer as "Firm but professional — no threats, no caps". The sample email asks a made-up customer to pay a USD 450 invoice that is 47 days overdue. It sets a deadline and gives a payment link, but it threatens nothing and does not use caps for emphasis.